**Briefing: How Smartsheet governed its Claude rollout**

Smartsheet is a work management platform used by more than 120,000 organizations. In early 2026 it deployed Claude on three surfaces: a conversational AI layer for customers, Claude Code for its engineers, and Claude Enterprise for every employee. Anthropic's customer story about the company lists AWS as the partner.

Governance shaped the decision as much as model performance did, according to Ravi Soin, Smartsheet's Chief Information & Security Officer. He said that when the company chose to deploy AI company-wide, the question was not only which model performed best but whether Smartsheet could govern it the way it governs everything else. His answer was the route that Claude took, through AWS's Amazon Bedrock:

"Routing through Amazon Bedrock meant Claude inherited our existing controls: auditability, data residency, and the access policy as code our enterprise customers already rely on."

The three controls Soin named were ones that Smartsheet already had in place, and in his account Claude came under them because of the Bedrock routing. He credited this with making a company-wide rollout "something we could stand behind."

Anthropic's story adds that the same infrastructure gives the team full visibility into how AI is used. Drew Garner, SVP of AI & Data Platform at Smartsheet, said the company built dedicated reporting that links token usage to code written, pull requests merged and code deployed, and that it uses this reporting to find working patterns and share them across the organization.